**Q: What does the Kotlin MCP tutorial client need at startup? Mine exits before it connects.**

The `main` function of the Model Context Protocol (MCP) Kotlin tutorial client checks two things with `require` before doing any work: a command-line argument holding the server path, and an `ANTHROPIC_API_KEY` environment variable, read with `System.getenv`, that is neither missing nor blank. Once both checks pass, it creates the tutorial's `MCPClient` class and, inside `client.use`, connects to the server named by the first argument and starts the chat loop. The whole function runs in `runBlocking`.

```kotlin
fun main(args: Array<String>) = runBlocking {
    require(args.isNotEmpty()) { "Usage: java -jar <path> <path_to_server_script>" }

    val apiKey = System.getenv("ANTHROPIC_API_KEY")
    require(!apiKey.isNullOrBlank()) { "ANTHROPIC_API_KEY environment variable is not set" }

    val client = MCPClient(apiKey)
    client.use {
        client.connectToServer(args.first())
        client.chatLoop()
    }
}
```